**Getting Claude Code to read a review bot's comments**

An automated reviewer may comment on your pull request while Claude, in the middle of a watch, ignores what it wrote. A watch is what Claude Code calls Claude's follow-up on an open pull request. The solution is to add the bot by name. GitHub bots are identified by username with the `[bot]` part dropped, while GitLab takes a username belonging to a project member or GitLab Duo. At the Claude Code prompt, type that name after `/steward +`. Sessions with a limited watch can't add a bot this way.